**The Compliance API Activity Feed: time span and contents**

The Activity Feed is the part of Anthropic's Compliance API that logs organization events. Each entry describes who did what and when. Typical entries cover authentication, chat creation, file uploads, project changes, administrative actions, and similar resource events. The words inside a conversation are absent, because the feed captures neither prompt text nor model responses. Message bodies and file contents come from the chat, message, and file endpoints, called with a Compliance Access Key (a key created in claude.ai) that carries the `read:compliance_user_data` scope.

Two numbers describe the feed's timing. It retains 6 years of organization activity, and a new event can be queried within 1 minute of occurring.

The 6-year window has a starting boundary. Recording is not retroactive, so the feed goes back no further than the moment the Compliance API was first enabled for the organization, and earlier activity is not backfilled. Access Transparency events are the exception. For an organization enrolled in Access Transparency, those events are recorded even while the Compliance API is off, which means that some of them can carry dates earlier than first enablement.

Events and content also age on separate schedules. The feed's retention is independent of the organization's content retention policy. Chats, files, and project content follow whatever retention rules the organization has configured, which are indefinite by default, unless a user deletes the content sooner. A shorter content policy therefore does not shorten the 6 years that the feed keeps the event recording a chat's creation.